The end of a sign-in connection, the lasting link between an OAuth app and a user's Claude account in the Sign in with Claude beta, affects each of the user's tokens on its own schedule, no matter who unlinks:

- **Refresh token:** it stops working at once.
- **Access token:** it stops working within a few minutes.
- **ID token:** it remains valid until it expires, which is 10 minutes after issue.